**Troubleshooting: a skill in Claude has no "Share" button**

*Applies to:* Claude Team and Enterprise plans. Skills are packages of specialized knowledge and workflows that extend what Claude can do, and members manage them in Customize > Skills.

*Symptom:* You want to pass a skill to colleagues, but no "Share" button is shown.

*Check 1: your organization's starting defaults.* The Skill sharing toggle starts out on for Team plans. It also starts out on for Enterprise plans that haven't set a skills preference. Organizations with HIPAA readiness or another regulated configuration are the exception. There, skills and skill sharing both begin switched off, and an admin can enable them.

*Check 2: the two additional toggles.* Share with organization and Share with groups are off by default. An owner has to open Organization settings > Skills and enable at least one of the sharing toggles before the "Share" button appears.

*Check 3: your role.* When an organization uses custom roles, the organization-level toggles aren't sufficient. Your own role must also have the capability named Share skills with groups enabled.

*Resolution:* If the option to share is missing, contact your organization owner. A useful message covers three points:

- whether skills and skill sharing are enabled for the organization
- which sharing toggles are on in Organization settings > Skills
- whether your custom role, if you have one, includes Share skills with groups